**Where does the schema go in newly written code?**

Someone starting a fresh Claude API integration may find older sample code that puts a JSON schema in `output_format`. That field dates from the structured outputs beta and is deprecated, so new requests shouldn't copy it. The schema that shapes Claude's JSON response belongs in the `format` entry of `output_config`, written `output_config.format`. No beta header has to accompany a request that uses it.